**`add_dirs` and project configuration in plugin evals**

`add_dirs` lists directories for a case in `claude plugin eval` (Claude Code v2.1.269 or later), and those directories grant read access only. Project configuration doesn't load in a run at all: no `.claude/` directory, `CLAUDE.md`, or `.mcp.json` is picked up, whether it sits above the run's workspace or inside it. That includes such a file written by the case's `scaffold_script`, the script that supplies files and git state.